**`setModel()` and `setPermissionMode()` in the Claude Agent SDK**

`setModel()` / `set_model()` switches the model of a running Claude Agent SDK session, and `setPermissionMode()` / `set_permission_mode()` switches its permission mode, which governs what the agent can do without approval. They work on sessions started with streaming input. TypeScript exposes them as methods on the object `query()` returns. Python puts them on `ClaudeSDKClient`, because Python's `query()` returns a plain iterator without control methods.

```typescript
// session is the object returned by query()
await session.setModel("claude-opus-5");
await session.setPermissionMode("acceptEdits");
```

```python
# client is a ClaudeSDKClient
await client.set_model("claude-opus-5")
await client.set_permission_mode("acceptEdits")
```